**Pre-approving tools for a Claude Code skill**

If a skill relies on certain tools and you don't want Claude to ask permission for them, you can pre-approve those tools in the skill itself. The approval takes effect when the skill is invoked and is only temporary. In Claude Code, this list goes in the `allowed-tools` field of the YAML frontmatter at the top of `SKILL.md`. Write the tool names as a YAML list, or as one string separated by commas or spaces.

```yaml
---
description: Search the codebase for usage patterns
allowed-tools:
  - Read
  - Grep
---
```